The Shopify plugin for Claude lists 24 tools in its Claude marketplace entry. They cover products, collections, orders, customers, inventory, discounts, analytics, images, shop information and GraphQL. Examples include `create-product` for products, `list-orders` for orders, `set-inventory` for inventory, `get-shop-info` for shop information and `graphql_query` for GraphQL.